**Looking for "v2" or "v3" of the Claude API and can't find either. How is the numbering supposed to work?**

The versions you select with the `anthropic-version` request header are named by date. There are three of them:

- `2023-01-01` was the initial release.
- `2023-06-01` came next.
- `2026-10-21` is the newest.

Anthropic recommends using the latest version whenever possible, which currently means this header:

```
anthropic-version: 2026-10-21
```

One platform condition affects that choice. On Amazon Bedrock, `2026-10-21` is available for Claude 4.7 and later models, and applications that call earlier Claude models on Bedrock should keep the API version they use today.